# Troubleshooting: the Compliance API answers with a bare `Not found`

**Symptom.** A call to Anthropic's Compliance API fails with HTTP 404, error type `not_found_error`, and a message that names no resource:

```json
{
  "error": {
    "type": "not_found_error",
    "message": "Not found"
  }
}
```

**First suspect: the credential.** This body is what most Compliance API endpoints send when a request carries no credential they accept. Either the request had no API key at all, or the key was the wrong kind. Two key types are accepted: a Compliance Access Key (`sk-ant-api01-...`) and a Console Admin API key (`sk-ant-admin01-...`). A Developer API key (`sk-ant-api03-...`) is not one of them.

**Why it misleads.** A request to a nonexistent path produces an identical status, type and message, so the response alone cannot separate a key problem from a bad URL. The body has nothing to do with any resource ID. Even a list endpoint with no ID in its path, such as `GET /v1/compliance/activities`, returns it.

**Steps.**

1. Confirm that the key travels in the `x-api-key` header.
2. Read the key's prefix. It must be `sk-ant-api01-` or `sk-ant-admin01-`.
3. Compare with other calls. When the header and key are correct and other paths succeed, check the failing path against the Compliance API reference.
4. Consider whether the call goes to a transparency log endpoint. There, a valid key can still receive a bare `Not found`, meaning that no log exists which this key can read.
5. Treat the Security posture endpoint separately. A bare `Not found` from it does not indicate an unauthenticated request, and the Security posture results reference lists its causes.

If you escalate to support, include the value of the `request-id` response header.